**Q: Why would Sonnet 5.5 and Haiku 5.5 need different handling for text a person sends while tools are running?**

Claude Sonnet 5.5 and Claude Haiku 5.5 are trained to resist prompt injection through tool results. A system message placed right after a tool result might look like untrusted text to them and be ignored. In the Claude Messages API, relay the user's words on these two models as a `text` block after the last `tool_result`, inside the same `user` message:

```json
{
  "role": "user",
  "content": [
    { "type": "tool_result", "tool_use_id": "toolu_01", "content": "3 files renamed" },
    { "type": "text", "text": "Please update the imports too." }
  ]
}
```

Keep your application's own notices out of that block; they go in a system message after the `user` message.